Once a marathon training app has settled a runner's sixteen-week plan, the remaining chat is about shoes and rest days. The developer wrote a scrubber to delete old consultation records from the history before switching the stronger model off.

The scrubber can go. With the advisor tool (beta, Messages API), an executor model consults an advisor model, and the advice lands in `advisor_tool_result` blocks. A later request may leave the tool out of `tools` while those blocks remain. The API accepts the request and keeps them, and the model cannot call the advisor in it. Two conditions apply: no advisor call is still pending, and the `advisor-tool-2026-03-01` header is still sent, because the API needs it to accept those blocks.

That header does not cover thinking blocks. If the history contains them, removing the tool invalidates them and the request can get a 400 error.